The Anthropic PHP SDK (`anthropic-ai/sdk`) and the Anthropic Rust SDK (`anthropic`) are client libraries for the Claude API, and each is installed alongside a second package. For PHP, one Composer command adds the SDK and Guzzle at version constraint `^7`:

```bash
composer require "anthropic-ai/sdk" "guzzlehttp/guzzle:^7"
```

For Rust, two Cargo commands add the SDK and Tokio, the latter with its `macros` and `rt-multi-thread` features:

```bash
cargo add anthropic
cargo add tokio --features macros,rt-multi-thread
```